**Q: I want Claude Science to save output into a single directory on my Linux box, just for today's chat. Can I keep it that narrow?**

Yes, on a Linux machine connected with remote control (the **Add compute** command). Ask Claude to change or save files in the folder, tell it to ask for only that folder, and then allow the request. The permission lasts for the rest of that chat. The broader choice, switching **File access** to **Read and write**, would apply to every chat on the machine.

Even this narrow grant lets code change and delete files with no undo, or leave a file that later runs as you outside the sandbox. When the folder is riskier, such as one holding programs, Claude explains the risk and asks again.